**`k12-check-for-understanding`: no provenance talk**

The `k12-check-for-understanding` skill in Anthropic's anthropics/k12-teacher-skills repository keeps both of its output files silent about where anything came from. There is no `KG` or `Training` badge on a distractor (wrong-choice) row, no Source column, no badge in the meta block or on a callout, and no note that a lookup returned nothing. Retrieved data still shapes every row; the file just does not narrate it. The skill calls an empty progression result a fact about the retrieval, not the mathematics, so the teacher guide states the prerequisite and next-step routing it has and stays quiet on the rest.